Thinking blocks from previous responses are best left in the history for the Claude API to sort out. On a later user turn, resending them is recommended: the API keeps or strips them depending on the model and bills only the ones it keeps. After a model switch, they should be sent too, because the API drops whatever the new model can't read, at no charge. A developer who strips another model's blocks by hand also loses a fallback credit.